A caterer on Zoho Books sees her total cash in Claude's business overview but no comparison with last week, and she asks why the change is missing.

The explanation lies in how the business-pulse skill, part of Anthropic's Small Business plugin, reads Zoho Books cash. It calls `list_bank_accounts` with `filter_by=Status.Active`, passing the `organization_id` obtained from `list_organizations`, and sums `current_balance` across bank and cash accounts. The field `bcy_balance` holds the same figure in base currency.

That call gives a present balance only. According to the skill, there is no history endpoint for it in Zoho Books, so the week-over-week delta needs the figure stored from the prior pulse. Without a stored figure, the delta is omitted. If the caterer has no earlier pulse figure on hand, she gets the summed balance without the weekly change.